**We're on a Team plan and mostly use chat. I figured the new version of projects launched everywhere on the same day as Claude Code. Didn't it?**

It didn't. On September 17, 2026, Anthropic said the new version of projects was rolling out in stages, starting with Claude Code. Chat, Cowork, Team, and Enterprise were to follow. The first stage was a beta for select Pro and Max Claude Code users, with more joining over the following week, so both chat and the Team plan fell among the later stages as of that announcement.